**Nothing to browse and no obvious error**

Sam, a junior web developer, added his team's plugin catalog last week. Today he opens the plugin panel to look for a formatter and finds the list blank, with no failed command in his scrollback to search for.

In Claude Code, plugin problems don't always surface as a message at install time. When a plugin or its marketplace, the catalog Claude Code installs plugins from, can't be found, read, or trusted, the related messages can appear later in the **Errors** tab of `/plugin`. The trouble can also show up as an empty **Discover** tab, which matches what Sam sees.

He starts a session with `claude` and types the command at the Claude Code prompt, not in his shell:

```text
/plugin
```

In the interactive panel that opens, he checks the **Errors** tab for a message to look up.